Adaeze writes a small preview window for her team's meeting app, and her drawing code accepts only red, green and blue. The Zoom Windows Meeting SDK gives her Y (brightness), U (blue-difference) and V (red-difference) values instead.

The raw video capture guide in the Zoom plugin for Claude converts one pixel using integer math:

```cpp
void YUVtoRGB(unsigned char y, unsigned char u, unsigned char v,
              unsigned char& r, unsigned char& g, unsigned char& b) {
    int c = y - 16;
    int d = u - 128;
    int e = v - 128;

    int red   = (298 * c + 409 * e + 128) >> 8;
    int green = (298 * c - 100 * d - 208 * e + 128) >> 8;
    int blue  = (298 * c + 516 * d + 128) >> 8;

    r = (red < 0) ? 0 : (red > 255) ? 255 : red;
    g = (green < 0) ? 0 : (green > 255) ? 255 : green;
    b = (blue < 0) ? 0 : (blue > 255) ? 255 : blue;
}
```

The offsets subtract 16 from Y and 128 from U and V. Red depends on `c` and `e`, blue on `c` and `d`, and green on all three. The last lines clamp every result to the range 0 to 255 before it is stored in an `unsigned char`.